Leila, a bootcamp graduate, is writing her first Model Context Protocol (MCP) server for a shoe store. She wonders how the checkout step will know which items were picked several calls earlier.

The explicit state handle pattern in SEP-2567 (Final, created 2026-03-11) answers this: a creation tool returns an ID, and the model threads it through later calls. First comes a `tools/call` that creates the basket:

```jsonc
// → tools/call
{ "name": "create_basket", "arguments": {} }

// ← result
{ "content": [{ "type": "text", "text": "Created basket bsk_a1b2c3" }],
  "structuredContent": { "basket_id": "bsk_a1b2c3" } }
```

The model then supplies that handle on each following call:

```jsonc
// → tools/call
{ "name": "add_item",
  "arguments": { "basket_id": "bsk_a1b2c3", "sku": "shoes" } }

// → tools/call
{ "name": "checkout",
  "arguments": { "basket_id": "bsk_a1b2c3" } }
```

None of this extends the protocol. `basket_id` is an ordinary string field in `structuredContent` and an ordinary string argument to `add_item` and `checkout`.